Dana runs support engineering for a small SaaS company, and her mornings go to copying error reports out of Sentry and pasting them into her terminal so Claude can read them. She would rather have Claude Code look things up in the service itself.

An MCP server does this job. MCP, the Model Context Protocol, gives Claude Code tools beyond its built-in set, and hosted services such as Sentry, Linear and Notion run their own MCP servers. These servers sit behind OAuth, so the setup has two parts: Dana registers the server's URL with Claude Code, and then she signs in to the service through her browser.

For Sentry the URL is `https://mcp.sentry.dev/mcp`. When she later wants Linear or Notion connected, she looks up that service's URL in the Anthropic Directory or in the service's own documentation and follows the same two steps.